**Q: Our kids' app uses Anthropic's API behind a friendly buddy character. Can we just let children think the buddy is a real person?**

No. Anthropic's guidelines for organizations that let minors directly interact with products incorporating its API(s) include a disclosure requirement: organizations must tell their users that they are interacting with an AI system rather than a human. This is phrased as a "must," so the children using your app need to be told that the buddy is an AI system. Disclosure is one of three safeguard areas in the guidelines, along with additional technical measures and regulatory compliance.